While building a spreadsheet, an agent makes many implementation choices, and those choices should not sway the verdict on the finished file. For that reason the evaluation runs in its own context window, apart from the main agent's. The component doing the evaluating is the grader, which Claude Managed Agents (beta) provisions automatically once an outcome is defined, meaning a description of the end result plus a rubric for measuring its quality.